**`override async close()` in two steps**

`override async close(): Promise<void>` is the signature for custom shutdown logic in a TypeScript subclass of `BetaAbstractComputerToolset20260801`, the beta computer use class in Anthropic's SDK. The body awaits the parent's `close()` and only afterward closes `this.display`, your own wrapper around whatever controls the desktop, such as a VNC client. In that sequence, no tool call is still using the desktop at the moment its connection goes away.

```typescript
override async close(): Promise<void> {
  await super.close(); // first, so no call is still using the desktop when it closes
  await this.display.close();
}
```